Ingrid likes how quickly Claude Code starts with `--bare`, but her code-review job needs house style instructions, one MCP server and a custom agent. She doesn't want to give up the fast start to get them back.

In bare mode, Claude has the Bash, file read and file edit tools, and Ingrid passes any other context explicitly with flags:

- System prompt additions: `--append-system-prompt` or `--append-system-prompt-file`
- Settings: `--settings <file-or-json>`
- MCP servers: `--mcp-config <file-or-json>`
- Custom agents: `--agents <file-or-json>`
- A plugin: `--plugin-dir <path>` or `--plugin-url <url>`

For her job she combines three of them:

```bash
claude --bare -p "Review auth.py" --append-system-prompt-file style.md --mcp-config mcp.json --agents agents.json
```

Hooks remain the exception: they don't run in bare mode, even from `--settings` or a plugin loaded with a flag.